Ten files per request and 50 MB per file are the limits to check before submitting documents for conversion into Markdown, element-level JSON, HTML or plain text with Unstructured Transform, a plugin listed in the Claude marketplace on claude.com. The file count applies to a single request, while the 50 MB size limit applies to each file in it.